`/simplify` and `/verify` are two Claude Code commands that sit next to `/code-review`, the command that looks for correctness bugs in your branch's changes. `/simplify` reviews for cleanup only, and it applies its fixes. `/verify` runs your app to confirm that a change works.

```text
/simplify
/verify
```